Picture two tools under the Claude SDK's beta tool runner: one adds two numbers, and the other searches documents and returns a large amount of text. The search tool is the better caching candidate, since its bulky result is worth keeping for later API calls. The feature involved is prompt caching, requested by adding `cache_control` to the tool result. The C# runner is an exception: it currently offers no hook for adding that field.